**Seeing files from the command line with an Anthropic API key**

With an API key stored in `$ANTHROPIC_API_KEY`, one shell command prints the metadata of files on the Claude API. The key travels in the `Authorization` header after the word `Bearer`, and the host is `api.anthropic.com`. No query parameters are needed, and the default page size of 20 items applies. The command reaches the List Files endpoint, `GET /v1/files`:

```bash
curl https://api.anthropic.com/v1/files \
    -H 'anthropic-version: 2026-10-21' \
    -H "Authorization: Bearer $ANTHROPIC_API_KEY"
```